An agency builds chatbots for several retailers and holds an administrative credential for each client's Claude Platform organization. A developer tracks which credential goes with which client in a spreadsheet and worries about running a cleanup script against the wrong one.

The Admin API answers the question directly. Its `/v1/organizations/me` endpoint returns the organization that the calling credential belongs to, so the script can print the name before changing anything. With the Python SDK:

```python
client = anthropic.Anthropic()

organization = client.organization.retrieve()

print(f"id: {organization.id}")
print(f"name: {organization.name}")
```

The JSON response has three fields: `id`, `type` (the value `"organization"`), and `name`.

```json
{
  "id": "12345678-1234-5678-1234-567812345678",
  "type": "organization",
  "name": "Organization Name"
}
```

The developer can compare `organization.id` with the expected client's ID and stop the script on a mismatch.